"Beauty lives in the process, not the final frame" is the principle attached to a rule about how Claude should prepare generative art. Under that rule, the philosophy written in the first step has to steer the next version toward expressing ideas through algorithms, and it is not to be a static image or a template. The line appears in `skills/algorithmic-art/SKILL.md`, the algorithmic-art skill of Anthropic's anthropics/skills repository.